A DevOps engineer wants a nightly job to keep a migration's status page fresh without anyone touching it. His plan is to run Claude Code headless, using `claude -p`, and have it push the new version live each morning.

Only part of that plan works with the project-artifact plugin. Publishing needs an interactive session, because headless `claude -p` runs don't have the `Artifact` tool, the built-in Claude Code tool that publishes pages to claude.ai. Automation can still build and update the page, so his nightly job can do that work. The publish step itself happens interactively, which means someone on his team opens an interactive Claude Code session to put the updated page live.